Pinning, which fixes a plugin to a chosen served version, controls what happens after an upload to the Claude Enterprise Plugins API. An unpinned plugin normally serves a new version to members the moment it is stored; with content scanning turned on, members can lose the plugin as a result. A pinned plugin only stores the upload, and members don't receive it until someone chooses it as the served version.